While reviewing a project's IAM grants, you may find some held by an identity you didn't create yourself. If the project uses Claude Models on Google Cloud (Anthropic managed), check before deleting, because the product ceases to work in the project once one particular identity loses its role grants. That identity is the service agent created when `claude.googleapis.com` was enabled, and its grants should be left alone.